Who approves a patent filing, and who gets an invention once it clears the first screen? Those answers form the approval chain, one of four pieces of company context recorded in the practice profile of Anthropic's ip-legal plugin. The other three are the patent filing strategy, the technology areas of interest, and the filing budget posture. All four are read by the invention-intake skill in the claude-for-legal repository, which instructs Claude to load the profile before it reads an invention disclosure.